To find out what @Claude is able to reach from a particular Slack channel, a team member does not have to involve an admin. Every reply from Claude carries a footer with a Configure option to click. Asking directly works too, with the message `@Claude what can you access from this channel?`. These are the two access checks that Anthropic's On-Call Kit gives for Claude Tag.